Delete file, pointed at an attachment of a project in claude.ai's new projects experience, removes the project's copy. That copy exists because the project holds its own version whenever a user attaches a file to a message. The file that the user uploaded can remain after the copy is deleted. Delete project has the same limit: removing the whole project can leave the upload. Both are Compliance API endpoints for Claude Enterprise organizations only.